# How to check a fleet for Claude Desktop on 3P before rollout

Claude Desktop on third-party (3P) is the standard Claude Desktop app plus a managed configuration that turns on third-party inference mode. For tasks, where Claude works with files and tools on the user's device, the app runs a virtual machine. The readiness check tells you whether a device can run that virtual machine before you install Claude Desktop on it. It is a small standalone program, so you neither install it nor sign in to it.

1. **List your hardware models.** Pick one device of each model in the fleet. Testing these before the broad rollout identifies unsupported models early.
2. **Download the matching build.** Five exist: macOS (one universal build), Windows x64, Windows arm64, Linux x64 and Linux arm64. The Windows x64 build comes from:

   ```
   https://claude.ai/api/desktop/win32/x64/cowork-readiness-check/latest/redirect
   ```

   and the macOS build from:

   ```
   https://claude.ai/api/desktop/darwin/universal/cowork-readiness-check/latest/redirect
   ```

3. **Open the downloaded program.** That starts the check. A device that passes reports **This computer is ready for Claude's workspace**.
4. **On Linux (beta), use a terminal.** Change to the folder that holds the file and run it without `sudo`:

   ```bash
   chmod +x cowork-readiness-check && ./cowork-readiness-check
   ```

   A ready Linux device prints `Result: SUPPORTED`. The check does not verify the Linux distribution or its version, so confirm separately that the device runs Ubuntu 22.04 or later, or Debian 12 or later.
5. **Cover virtual desktops separately.** On Windows virtual desktop infrastructure, run the check on one desktop in each pool, because Claude's virtual machine starts there only where the hosting platform exposes nested virtualization.